Action descriptions, the per-segment prompt lines saying what the subject does, implicitly cover prop and accessory state, according to the QuickDesign skill's narrative-arc reference. The reasoning is that Seedance (Seedance 2.0 in the QuickDesign CLI) follows the prescribed action, so what the line includes appears in the visual. One exception applies: if the desired state conflicts with the reference image, the reference image wins. The skill says Seedance treats that image as a strong visual anchor, not just a style hint.